Exporting spans from an Anthropic organization's workspaces to an OpenTelemetry collector requires a destination, which is owned by the organization. A destination records the OTLP/HTTP endpoint to deliver to, the headers attached to each delivery, the contents of the exported spans, and the workspaces included. When several enabled destinations cover the same workspace, all of them receive its spans. In the Anthropic Terraform provider, which is in public beta, a destination is managed as the `anthropic_telemetry_destination` resource.